# Design note: an "edited by" column for memory store history

**Goal.** Our internal dashboard shows the history of a memory store, fetched from the Claude API's beta List Memory Versions endpoint (`GET /v1/memory_stores/{memory_store_id}/memory_versions`). Each row should say who made the change.

**Data.** The author is in `created_by`, an actor object that we branch on by `type`. An `api_actor` is a direct API caller and carries `api_key_id` (`apikey_...`), which identifies the key without being its secret. A `user_actor` is a person, for instance in the Anthropic Console, with a `user_id` (`user_...`). A `service_account_actor` has a `service_account_id` (`svac_...`) and stands for a workload, such as one using Workload Identity Federation. A `session_actor` has a `session_id` (`sesn_...`). When no author was recorded, the field is `null` and the row shows "unknown".

**Column label.** We call the column "Edited by" and avoid "Owner". A `session_actor` is an agent that wrote through the store's mounted filesystem at `/mnt/memory/`, and the version does not record which API key created that session. The field therefore tells us who made the change, which may differ from who is ultimately responsible. Session rows get a control that retrieves the session for further provenance.

**Filtering.** Clicking an author reloads the list with the matching query parameter, either `api_key_id`, `session_id` or `service_account_id`. User rows are not clickable, since none of those three parameters takes a `user_...` value.

**Redactions.** A second column shows `redacted_by`, which is `null` for versions that were never redacted. Agents have no redact capability, so in practice it holds an `api_actor`, `user_actor` or `service_account_actor`.